A customer of a code-review bot writes in confused: they gave the bot a $500 monthly limit when they approved it, yet their company-wide limit is $300. They ask whether these are the same setting and whether one is a mistake.

They are two settings. In Linked billing, the beta Claude Platform OAuth feature that bills an app's Claude API usage to the customer's Claude organization, the app's spend cap is a US dollar amount that limits what that one app can bill the customer each month. The approval page labels it a monthly spend limit, which causes the mix-up. The organization's **Monthly spend limit** is set under Spend limits (https://platform.claude.com/spending/spend-limits) and covers all of the organization's usage. An app's cap is allowed to be higher than that limit, so $500 is valid. Either setting can refuse the bot's requests, with `linked_organization_spend_limit_reached`.